BlockchainQuery, a plugin in the Claude marketplace that gives Claude real-time blockchain data, lists two tools that are not tied to one protocol:

```
list_chains
get_chain_info
```

They are the first two entries among the 24 tools on the plugin's listing. Every other listed tool has a name that begins with a protocol prefix: `evm_`, `solana_`, `cosmos_` or `sui_`.